`anthropic_rbac_group_member` supports import in the Anthropic Terraform provider, which is in public beta. An existing membership of a User in an RBAC Group can be brought into the resource with the `terraform import` command. The import ID is composite: the RBAC Group's ID comes first, then a slash, then the User's ID.

```shell
terraform import anthropic_rbac_group_member.example_rbac_group_member '<rbac_group_id>/<user_id>'
```